**I assumed the AWS Serverless plugin for Claude just gives advice and can't actually touch anything in my AWS account. Have I got that right?**

No, it goes further than advice. The AWS Serverless plugin in the Claude marketplace has two parts. One is knowledge: the listing says it equips Claude with deep knowledge of four services, namely AWS Lambda, API Gateway, EventBridge and Step Functions. The other is an MCP server, and that server enables direct interaction with your AWS serverless resources. So Claude can both reason about those four services and work with the serverless resources you have on AWS. The plugin requires AWS CLI credentials and an installed SAM CLI.